**Datadog connector (optional)**

The Datadog connector is an optional addition when drafting an incident postmortem in Claude Cowork. Once connected, it attaches the error-rate and latency graphs for the impact window. Like other connectors, it gives Claude direct access to a tool under permissions the user controls. It complements the Slack and PagerDuty connectors, which supply the channel history and the alert timeline.